**We have an older Terraform binary. Is that enough to manage Claude agents?** *It's version 1.9, and I figured Terraform alone would cover it.*

No. The Anthropic Terraform provider (in beta) needs Terraform 1.11 or later, so a 1.9 binary has to be upgraded first. Terraform also isn't the only tool on the list: the `ant` CLI is a requirement as well, and at a terminal you use it to sign in with `ant auth login`.

Since you mention agents, a third condition applies to you. Managed Agents resources, such as `anthropic_beta_agent` and `anthropic_beta_environment`, call for an organization with access to Claude Managed Agents. That condition is specific to Managed Agents resources, while the Terraform version and the `ant` CLI are requirements of the provider in general.